A home-made "repair" function closes dangling quotes and braces so that a code-review dashboard can parse the edits Claude Code made on engineers' laptops. The repaired data sometimes ends with an odd sentence about truncation.

That sentence comes from the Compliance API's local session messages endpoint for Claude Enterprise. It limits tool strings with `tool_use_input_max_bytes` and `tool_result_max_bytes`, 10,000 bytes each by default. A string that hits either cap is cut on a character boundary, receives an in-band suffix such as `…[truncated; pass tool_result_max_bytes=-1 for the server max]`, and its block carries `"truncated": true`.

Since a `tool_use` block's `input` is a JSON-encoded string, a truncated one is not valid JSON. The dashboard should drop the repair function and parse inputs only from untruncated blocks. For the rest, it can raise the cap and refetch; `tool_use_input_max_bytes=-1` gives the server maximum of about 1 MiB.